After a news digest service switched from Claude Sonnet 4.6 to Claude Fable 5.2, its usage dashboard showed more input tokens for the same articles. The developer searched for accidentally duplicated text and found none.

The tokenizer, which splits text into tokens, explains the jump. Claude Fable and Claude Mythos 5, 5.1, and 5.2 use the tokenizer introduced with Claude Opus 4.7. A prompt counts roughly 30 percent higher on them than on models before Claude Opus 4.7. The exact increase depends on the content, so 30 percent is only an approximation. Usage and billing on these models reflect this tokenizer's counts, which means the higher figures feed the bill.

For accurate forecasts, the developer can send representative articles to Claude's free token counting endpoint, `/v1/messages/count_tokens`, with `model` set to `"claude-fable-5-2"`, and base estimates on the returned `input_tokens`.